Which value identifies an existing Anthropic object when you want Terraform to start managing it? Look up the resource on the Terraform Registry under the `anthropics/anthropic` provider, where each reference page shows the import ID. Put that value next to the address you want the object to have, and you have written an `import` block:

```hcl
import {
  to = anthropic_workspace.research
  id = "wrkspc_01AbCdEf23GhIj"
}
```

The Anthropic Terraform provider supports this for all of the resources that its "How the Terraform provider behaves" page lists.